**Every call in our app streams. I thought any change to a request breaks Claude's prompt cache, so are keep-alives off the table?**

They're still available. Claude prompt caching matches on the prefix of the rendered prompt: tools, then system, then messages. Streaming is a transport option and isn't part of that prefix.

This matters because a keep-alive, a repeat of the previous request with `max_tokens: 0` that refreshes the entry's timer, is rejected when combined with `stream: true`. Drop streaming for that single request and it costs you nothing, while your user-facing calls continue to stream as before. The keep-alive approach is the usual recommendation for 5 to 60 minute pauses on Claude Fable 5.2, Claude Fable 5.1, Claude Mythos 5.2 and Claude Mythos 5.1.